**I just started our Claude Enterprise MCP tunnel, grepped the tunnel client log for `relay authenticated`, and got nothing back. Did I break it?**

Not necessarily. If there are no log lines in the first seconds, run the search again. If `relay authenticated`, the message showing that Anthropic accepted your connect token, still doesn't appear, follow the troubleshooting case "The tunnel client never connects." Once the lines do show up, read them for your route names: a missing name means you need to add that route. On a research preview tunnel in claude.ai, this guidance holds only for release 3.0.0 or later.